**Q: I was setting up a cloud scheduled task with `/schedule` in Claude Code and saw "GitHub isn't connected to your Claude account." I assume I can't create the task until that's sorted?**

You can still create it. With `/schedule`, that message shows up as a setup note naming the repository, and the note doesn't block creating the cloud scheduled task. This differs from starting a cloud session from a local repository, for example with `/autofix-pr`, where the same message means Claude Code refused the launch.

To address the note, run `/web-setup` to connect your GitHub CLI login to your Claude account, or connect an account at https://claude.ai/connect-github.